**Q: We're on Python 3.12, but our lockfile holds an `anthropic` release below 2.19.0. Good enough for the Claude Managed Agents reference custom tool loop?**

Half of the requirement is met. The reference loop, the async pattern for answering custom tool calls with approvals, reconnects and restarts, needs both Python 3.11 or later and `anthropic` 2.19.0 or later. Python 3.12 passes, and your package version does not.

The package floor exists because 2.19.0 is the first version of the `anthropic` Python package with permission policies on custom tools. Those permissions appear on each `agent.custom_tool_use` event as `evaluated_permission`, which tells your client whether the call is allowed, needs approval (`ask`) or is denied. Raise the pin to 2.19.0 or later and regenerate the lockfile before adopting the loop.